The deploy stops with an error mentioning `Fn::Select`, and the engineer behind a recipe-scaling app for bakeries worries that half a stack now exists.

In the Amazon S3 CloudFormation template for Enterprise Frontier Safeguards (EFS) on Claude Platform, this error has one meaning: the stack's name is not `anthropic-storage-<RoleDigest value>`. `RoleDigest` is the 20-character parameter that makes the stack's role names its own. Nothing changed in AWS. He should put the right value in both places, the `--stack-name` and the `RoleDigest=` override, and run the command again.

Two related cases differ. An existing stack with some other name cannot take this file, so it should be kept as it is while he contacts Anthropic. If a stack was deployed with a wrong `RoleDigest` and **Test setup** in the Claude Console has not yet passed, the correction is to delete the stack and its unused bucket, then deploy again.